**Is MCP's `inputRequests` a list, and who names the entries?**

*I was about to model it as an array and let my client number the items. Is that right for Model Context Protocol 2026-07-28?*

It's a map, and the server picks the names. `InputRequests` holds the server-initiated requests that the client must fulfill. Each key is a server-assigned identifier, such as `github_login` or `capital_of_france`, and each value is a request object. In the schema's example every value has a `method` (`elicitation/create` for one, `sampling/createMessage` for the other) and a `params` object. The map appears in the `inputRequests` field of an `InputRequiredResult`. Keep the keys as received, because the client's answers in the `InputResponses` map use keys that correspond to them.